**Q: I'm checking the connector endpoints in Anthropic's financial-services repo. What addresses does it give for Daloopa, Morningstar, S&P Global, FactSet, Moody's and MT Newswires?**

The anthropics/financial-services repository lists these MCP connector URLs for the six providers:

- Daloopa: `https://mcp.daloopa.com/server/mcp`
- Morningstar: `https://mcp.morningstar.com/mcp`
- S&P Global: `https://kfinance.kensho.com/integrations/mcp`
- FactSet: `https://mcp.factset.com/mcp`
- Moody's: `https://api.moodys.com/genai-ready-data/m1/mcp`
- MT Newswires: `https://vast-mcp.blueskyapi.com/mtnewswires`

Two of the hostnames do not carry the provider's name. The S&P Global connector is on `kfinance.kensho.com`, and the MT Newswires connector is on `vast-mcp.blueskyapi.com`. These connectors are MCP servers that wire Claude to data, centralized in the financial-analysis core plugin. Access may require a subscription or API key from the provider.